`actions/create-github-app-token@v2` generates a GitHub App token in each of the Claude Code Action example workflows for Bedrock, Vertex AI and Microsoft Foundry with OIDC (OpenID Connect). The step has the id `app-token` and passes `app-id` from the secret `APP_ID` and `private-key` from the secret `APP_PRIVATE_KEY`. It is placed after the cloud authentication step and before `anthropics/claude-code-action@v1` runs.

```yaml
- name: Generate GitHub App token
  id: app-token
  uses: actions/create-github-app-token@v2
  with:
    app-id: ${{ secrets.APP_ID }}
    private-key: ${{ secrets.APP_PRIVATE_KEY }}
```